`limits.max_active_sessions` and `scheduler.max_concurrent_turns` both cap concurrent turns on a self-hosted Claude Managed Agents server, but each applies to a different `store.backend` value. `limits.max_active_sessions` (`CMA_LIMITS__MAX_ACTIVE_SESSIONS`) works with `memory` only. It is the most sessions that run a turn at once, defaults to `64`, and treats `0` as no limit. `scheduler.max_concurrent_turns` (`CMA_SCHEDULER__MAX_CONCURRENT_TURNS`) works with `postgres` only. It is the most turns one server runs at once, defaults to `128`, and has a minimum of `1`.